The logs for Oren's code-migration agent show that its requests for a conversation summary end in different ways. Most finish cleanly, one was cut off midway, and one stopped for another reason. He needs a rule for each case.

His agent uses server-side compaction, the Claude API beta feature (header `compact-2026-09-04`) that returns a compaction block, a summary that replaces older messages. The response's `stop_reason` tells him what to do:

| `stop_reason` | Action |
|---|---|
| `"compaction"` | Use the block. |
| `"max_tokens"` | The summary was cut off. Send the summary request again with a larger `max_tokens`. |
| Anything else | Leave the conversation as it is, and ask again after the next response. |

Oren therefore replaces his history only in the first case. If the same reason comes back again, Anthropic's docs list what to do for each one.